# How to find out who sent an Office agent prompt on a direct-provider deployment

On Amazon Bedrock, Google Vertex AI and gateway deployments, the spans that Office agents export to a custom OpenTelemetry collector do not name the user. Attributes such as `user.email` are marked [claude.ai-only]: they are populated only when someone signs in with a Claude account, and otherwise the key is left off the span completely. You recover the user by joining span data to logs you already hold.

1. **Select the root spans.** Filter your traces to `agent.query`. Office agents emit one per user turn, with SpanKind INTERNAL, and it is where session identity and document context are recorded.

2. **Read the join fields.** Take `session.id`, an opaque session identifier, and `document.url`, the URL of the Office document that was open. Both are present in every deployment mode.

3. **Join against your identity provider.** Match `session.id` and `document.url` to your identity provider's session logs. Those logs supply the user identity that the spans lack.

4. **Attach the context you want to report.** The same span carries:
   - `user.message`, the user's prompt, limited to the first 4000 characters
   - `agent.selected_model`, the model the user selected for the session
   - `office.platform`: PC, Mac, OfficeOnline, iOS, Android or Universal
   - `office.version`, the Office build number

`user.message` and `document.url` are tagged [content], meaning they hold user-generated data. A prompt longer than 4000 characters will be cut off in the span, so don't treat `user.message` as a guaranteed full transcript.

Organizations on Claude.ai Enterprise (OAuth) can skip the join, because their `agent.query` spans include `user.email` and `user.account_uuid` directly.